A school workshop technician needs a storage box for drill bits, and he already suspects the size will have to change when next term's kit arrives. He wants to keep something he can edit afterwards. The 3D Print Designer plugin in the Claude marketplace fits that need because of how it produces a part. Claude writes the design as OpenSCAD code, meaning the shape is expressed as code. Claude then checks a picture of the part and its measurements. Finally, Claude hands the code over so the user can change it later. The technician describes the box in words, receives an STL or 3MF file for the printer, and keeps the OpenSCAD code. When the new kit turns up, he has that code to alter.